**Questions and answers: the youngest and oldest bands in `k12-lesson-plan-creation`**

*What are the grade bands for social studies?*
Anthropic's `k12-lesson-plan-creation` skill, published in the GitHub repository anthropics/k12-teacher-skills, has a social studies reference file with four bands: K–2, 3–5, 6–8 and 9–12. Each band has its own settings for background knowledge, source types, analysis questions, the exit ticket and vocabulary, and these apply throughout the lesson.

*Do K–2 students read background material on their own?*
No. The skill calls for a read-aloud or a class discussion in place of independent reading. At the other end, students in grades 9–12 get background knowledge through complex texts and are expected to take notes and synthesize.

*What counts as a suitable source at each end?*
For K–2 the skill lists photographs, illustrations, artifacts and oral histories, and says to avoid dense text. High school lessons use challenging primary and secondary sources, and students source, contextualize and corroborate them independently.

*How do the analysis questions differ?*
Children in K–2 talk through the questions orally before they write. In grades 9–12 the questions push students to construct an argument and to acknowledge counterevidence.

*How much vocabulary is taught?*
A K–2 lesson is capped at 4 words, and each is defined with visuals or gestures. A 9–12 lesson assumes discipline-specific and college-level terms or reviews them quickly.